**Questions and answers about GIS Cloud in the Claude marketplace**

GIS Cloud is a cloud geographic information system (GIS) platform that Claude operates through an MCP server, a component that provides named tools.

*Can Claude look things up as well as change them?*
Yes. Read tools on the server include `get_feature`, `get_form`, `get_bookmark` and `get_datasource`, named for the objects they retrieve, along with `get_attribute_stats` and `get_current_user`.

*What can be removed through the server?*
Deletion tools cover map content (`delete_map`, `delete_layer`, `delete_feature`), tabular data (`delete_table`, `delete_table_row`), and other items (`delete_form`, `delete_bookmark`, `delete_file`). GIS Cloud's marketplace listing says that destructive actions are clearly flagged and that the user approves every write.

*What does an analysis request look like?*
The listing's example concerns flooding. It asks Claude to find all parcels that lie within 200 meters of the flood zone and then to list the ten with the largest area.

*Can a single request span several stages?*
One example in the listing is labeled as end to end, in one ask. The user requests a map of last month's bridge inspections, a flag on anything rated poor, and a PDF report that includes the inspector photos and notes.

*Does GIS Cloud cite a certification?*
According to its listing, GIS Cloud holds ISO 27001 certification.

*How widely is it used?*
The figure given in the listing is that GIS Cloud serves organizations in 60+ countries.